# Standing instructions in Claude Cowork

A Claude Cowork session begins with an outcome that the user describes. Claude then carries out the steps toward it, which can include reading files, calling the user's connectors, and producing documents. Sessions run from claude.ai or Claude Desktop. This passage describes accounts where **Chat** and **Cowork** are separate options in the message box.

Much of what a user tells Claude stays the same from one session to the next: preferences, conventions, and background. Standing instructions record that material once so that it needn't be retyped. They exist at two scopes, the whole account and a single folder.

**Global instructions** cover every Cowork session. They live under **Settings > Cowork** (claude.ai/settings/cowork). The user clicks **Edit** beside **Global instructions**, enters the text, and clicks **Save**. A general preference such as "use British spelling" suits this scope.

**Folder instructions** cover one folder that has been selected in a session, and working in a folder on the computer requires Claude Desktop. The instructions are kept in a file named `CLAUDE.md` inside that folder, describing how Claude should work there. The user can write and edit the file by hand or ask Claude to do so. Whenever Claude reads or changes it, the session lists the file as **Folder instructions**. A convention that matters only for one body of work, such as how reports in that folder are named, belongs here.